Tomás maintains a remote connector for a bug-tracking service and is writing test cases for every route by which a person could start registering with their Claude account. So far his list has one entry, the directory page.

With the beta Claude sign-in option for connectors, the "How do you want to sign in?" dialog box appears when a person adds the connector from places such as these:

* The connector's listing in the Connectors Directory
* A connector suggestion in a chat, in Cowork, or on the **Code** tab
* A plugin that includes the listing's server address

Tomás should run these cases on claude.ai or in Claude Desktop, because the Claude mobile apps never show the dialog box. The plan also affects the result. On Enterprise, the dialog box appears only on the connector's test page.